# Monthly review runbook for a Claude Console organization, written July 2025

This runbook was drafted for an imagined two-person team with a Go service that calls the Claude API. The reviewer holds the Developer role in the Claude Console.

1. **Open the Usage page and look for 429 errors.** A 429 is a rate limit error. The Usage page began showing 429 error rates on May 22, 2025, and the same update added minute-level and hour-level granularity. Narrow the view to the hour or minute when the service reported trouble.
2. **Open the Cost page.** The Developer role gained access to it on June 23, 2025. Before that date the role could reach Usage but not Cost, so any team note that says otherwise predates the change.
3. **List the models that the service calls.** Anthropic announced the deprecation of Claude Opus 3 on June 30, 2025. Flag every call to that model for the next planning meeting.
4. **Check the client library.** The Go SDK moved from alpha to beta on March 31, 2025 and reached its first stable release on May 22, 2025. A version pinned between those dates is a beta version.
5. **Compare temperatures across Console prompts.** On February 24, 2025 the default temperature for new Console prompts changed from 0 to 1, for consistency with the API default. Saved prompts were left unchanged, so an older prompt and a newer prompt may hold different values even when nobody edited either one. Record the value next to each prompt before comparing outputs.